**Q: My eval shows the new prompt for our Claude app is "33% faster than baseline." Is that the headline I should report?**

Lead with the absolute numbers and give the percentage second. For side-channel metrics, meaning latency, cost and token counts recorded alongside the quality score, the report should open with something like "19.8 s/turn, $0.031/call, 480 output tokens" and only then add "33% faster than baseline." The absolute value is what gets felt in production. A percentage by itself hides the scale: a reader can't tell whether you are talking about 2 s or 20 s per turn, and those are very different experiences.